A trip-planning agent running on Claude is now supposed to write a packing checklist file for every itinerary. Its developer confirmed before tuning that the agent is able to create the file. The eval score for the latest round is flat, and he cannot tell whether checklists don't help or were never written.

Those are two questions, and `/claude-api hillclimb` keeps them apart: did the mechanism engage, and did it help. He adds a column, separate from the score, for a leading indicator of the mechanism firing, in this case how often the checklist was produced. For other agents the indicator could be tool calls or writes to memory. His earlier test was a wiring probe, which shows only that the mechanism can work. The engagement rate shows whether it actually did in a particular round.